**Question:** Claude on Azure: what's the offering called, who bills for it, and how does sign-in work?

**Answer:** The offering is Claude in Microsoft Foundry, launched on November 18, 2025 to bring Claude models to Azure customers. At launch it used Azure billing, so charges ran through Azure, and it used OAuth authentication. Those two points are the ones to pass along to whoever handles payment and access on your team. On the technical side, the launch gave access to the full Messages API. Search for the name "Claude in Microsoft Foundry" when you look for setup instructions.